**Could I use Inference hooks as an output filter, to stop a bad answer from Claude before the user reads it?**

No. Claude's final response to the application is not hooked today, so your AI security server, the HTTPS service that gives allow or deny verdicts for a Claude Enterprise organization, doesn't get to rule on it.

The hooks cover what flows into inference. The `prompt` event fires one time for each governed inference request, before inference starts, provided **Check prompts and tool calls** is on (the default). A tool result coming back to Claude, such as meetings returned by an O365 connector in Cowork, is also checked before Claude uses it. Tool calls themselves can be checked before they run if your organization turns on **Validate tool calls**.